**I've been poking around the Zoom plugin for Claude and saw workflows like `/start` and `/debug-zoom`. I assume the macOS Video SDK skill is another one I call myself the same way?**

No, that assumption doesn't hold. The `zoom-video-sdk-macos` skill, in the partner-built Zoom plugin of Anthropic's knowledge-work-plugins repository, is marked as not user-invocable. The header of its SKILL.md file sets that flag and lists five trigger phrases:

```yaml
user-invocable: false
triggers:
  - "video sdk macos"
  - "zoom video mac"
  - "macos custom video"
  - "mac desktop video sdk"
  - "video sdk cocoa"
```

Four of the phrases contain "mac" or "macos", and the fifth uses "cocoa". The `/start` and `/debug-zoom` entries you saw are listed in the plugin's README as explicit slash workflows.